A developer has rewritten an instruction file that her team's Claude Code setup depends on. She believes the new version is better, but a colleague wants it to compete against alternatives before it replaces anything.

vouch-promote, part of the Vouch plugin, is built for that decision. The Vouch listing describes it as a way to "Tournament-gate ANY change to a Claude Code artifact", meaning a change has to get through a tournament before it is promoted.

The range of candidates is wide. They can be prompts, SKILL.md files, subagent definitions, MCP/settings configs, hooks, agent flows or full pipeline.md files. Her rewritten SKILL.md qualifies as a candidate, and so would a later edit to a hook or an MCP config, so the team can use vouch-promote as the gate for each of those kinds of change.